**If I edit only `betas` on an `anthropic_beta_claude_tag_bundle_target`, does Terraform recreate it? And what if the API starts rejecting one of my values?**

There is no re-creation in that case. `betas` is the optional list of extra values that the Anthropic Terraform provider sends in the `anthropic-beta` header for this resource, and changing only that list updates the resource in place. That sets it apart from `bundle_id`, `type`, `slack_channel_id` and `slack_workspace_id`, each of which destroys and re-creates the resource when changed.

Should the API stop accepting one of the values, correct the `betas` list in your configuration and then run:

```shell
terraform apply -refresh=false
```